**`sandbox.enableWeakerNestedSandbox` in Claude Code**

`sandbox.enableWeakerNestedSandbox` is a Boolean Claude Code setting for Linux and WSL2 only, with a default of `false`. It lets the Linux sandbox run inside an unprivileged Docker container, where bubblewrap can't mount a fresh `/proc`. With `true`, the inner sandbox bind-mounts the container's existing `/proc`, exposing process information that a fresh mount would hide. Security is reduced, so use the setting only when the outer container already provides the isolation you need.

```json
{
  "sandbox": {
    "enabled": true,
    "enableWeakerNestedSandbox": true
  }
}
```